**Reviewing a teammate's PR: they call `client.beta.messages.create` with `betas=[...]` for Claude's background compaction. Is that list actually needed, or is it leftover boilerplate?**

Keep it. Background compaction, also called async compaction, has Claude summarize a conversation while new turns continue on the full history. It is a beta feature of the Messages API, and it requires the beta header `compact-2026-09-04`. In the Python SDK, the `betas` list is how that value is passed:

```python
summary = client.beta.messages.create(
    model="claude-opus-5-6",
    max_tokens=16000,
    betas=["compact-2026-09-04"],
    messages=history.copy(),
    compaction={"type": "summarize"},
)
```

While you're reviewing, check the `model` argument too. The beta covers select models only, and the supported set depends on the platform. Claude Opus 5.6, shown here, is supported on the Claude API.